**`tsconfig.json` for the TypeScript MCP client**

The `tsconfig.json` file sits in the project root of the TypeScript Model Context Protocol (MCP) client tutorial and configures the compiler. It targets ES2022, uses `Node16` for both modules and module resolution, writes output to `./build`, includes `index.ts` and excludes `node_modules`.

```json
{
  "compilerOptions": {
    "target": "ES2022",
    "module": "Node16",
    "moduleResolution": "Node16",
    "types": ["node"],
    "outDir": "./build",
    "rootDir": "./",
    "strict": true,
    "esModuleInterop": true,
    "skipLibCheck": true,
    "forceConsistentCasingInFileNames": true
  },
  "include": ["index.ts"],
  "exclude": ["node_modules"]
}
```